**`anthropic_version` body field on Google Cloud (Google managed)**

`anthropic_version` is the JSON body field that carries the API version in the Google Cloud (Google managed) example of the beta Create a Message endpoint (Messages API). That request sends no `anthropic-version` header, whereas the Claude Platform on AWS, Google Cloud (Anthropic managed) and Microsoft Foundry examples all use the header.

```json
{
  "anthropic_version": "2026-10-21",
  "max_tokens": 1024,
  "messages": [{"content": "Hello, world", "role": "user"}]
}
```